Among Anthropic's customer case studies is one about a medium-sized financial services company in North America that uses the Claude Platform, with Google listed as partner. The company with that combination of industry, size, location, product and partner is Coinbase, the cryptocurrency exchange, which applies Claude to customer support and operational efficiency.